**Q: Which lines of the retry's bill get cheaper when I use a fallback credit token, and which stay put?**

One line gets cheaper. With fallback credit (a Claude Platform beta, header `fallback-credit-2026-07-01`), a refused request can be retried on a second model, the fallback model, using the token that came with the refusal. The tokens that the refused request read from its cache are then billed at the fallback model's cache read price rather than its write price. That read price differs by model, so look up the one you retry on.

All remaining tokens are charged at the usual model prices. That includes any partial response from the refused request that you send back in the retry: it counts as normal input and gets no discount.